**Running `modernize-review` headless, with no pop-ups available. Does Claude guess the verdicts?**

It is told not to. The `modernize-review` command of the code-modernization plugin for Claude Code normally asks about business rules through the AskUserQuestion tool. In a headless run without that tool and without typed verdicts, the command instructs Claude not to guess, to leave every rule unreviewed and to say so.

Verdicts can be typed into the request itself, for example:

```
RULE-004 wrong: it truncates on purpose
```

Typed verdicts are recorded as given, and no pop-up appears for those rules.